Hosts who want to divide a Zoom meeting's participants into smaller groups use breakout rooms, and developers can create, manage and control those rooms programmatically through SDK APIs. A guide to those APIs exists as the Breakout Rooms reference inside the meeting-sdk skill of the Zoom plugin. That plugin, built for Claude, helps plan, build and debug Zoom integrations, and its files sit under `partner-built/zoom-plugin` in the GitHub repository anthropics/knowledge-work-plugins.